# Worked example: staying inside Code Review's include limits

A team uses Claude Code's Code Review on a repository with a protected default branch, so `@` lines in the root `REVIEW.md` are replaced by the files they name. The team checks its plan against each limit.

| File | Bytes | Links to repository files |
| :- | :- | :- |
| `REVIEW.md` | 20,000 | 30 |
| `review-security.md` | 60,000 | 25 |
| `.claude/skills/api-review/SKILL.md` | 28,000 | 12 |
| `review-api.md` (new) | 50,000 | 15 |

**File count.** Three different files are included, and the ceiling is eight. The skill is one of the three. There is also a ceiling of eight skill lines, where a repeated line counts again, and the team has one.

**Skill size.** At 28,000 bytes with frontmatter, `SKILL.md` fits its own limit of 30,000 bytes.

**Combined size.** The skill counts toward the shared total, so the four files add up to 158,000 bytes. The total must stay under 150,000. A file that would reach the limit is skipped whole instead of being cut short, and the check run reports how many include lines were skipped for the byte or file limit. Trimming `review-api.md` to 40,000 bytes brings the total to 148,000.

**Links.** At most 64 Markdown links are allowed across `REVIEW.md` and its included files. Links in a skill file are exempt, as are `http`, `https`, and `mailto` addresses and `#` anchors. The count is 30 + 25 + 15 = 70. This overage has the widest effect: the review would skip the entire root `REVIEW.md`, and the check run would say the instructions weren't applied. Removing six links brings the count to 64, which is allowed.